**A user asks my assistant about the weather at the start of a chat, then again twenty messages later. `get_weather` is a deferred tool on the Claude API. Am I supposed to un-defer it after the first use so it stays available?**

There's no need to. When the tool search tool discovers `get_weather`, the result contains a `tool_reference` block, a pointer naming the tool. The API expands these pointers into full definitions across the whole conversation history, including earlier turns. Claude can therefore call `get_weather` on that later message without running another search.

Your part is to keep the assistant's content in the history unchanged, including the `tool_search_tool_result` block, and to keep sending the same `tools` array with every deferred definition. You never expand a `tool_reference` yourself.